**A brewery trusts its distributor, but the trigger is refused**

Whenever a batch is kegged, a brewery's agent should start the distributor's Claude Code routine that refreshes stock listings. The distributor supplied the routine's token, the brewery trusts that organization, and the trigger request is sent from a `limited` cloud sandbox on Claude Managed Agents (beta).

The request is set to return 403. When a sandbox triggers a Claude Code routine, the routine's token counts as the key. This token belongs to an organization other than the session's, and trusting that organization creates no exception.

The error reaches sandboxes in stages from December 14, 2026, so an early test may pass. The brewery should move the trigger request out of the sandbox regardless of what that test shows.